Lucía uploads plugin updates for her engineering group and treats any 200 as the end of the job. A teammate asks whether anything in the files was flagged, and she has no answer.

The version object returned by Create Plugin Version (`POST /v1/organizations/plugins/{plugin_id}/versions`) in the Plugins API includes `content_scan`, that version's content scan. A sample successful response shows three fields:

```json
"content_scan": {
  "assessment": "warn",
  "reason": "credential_exposure",
  "status": "completed"
}
```

That sample is a 200, so a stored version can carry an `assessment` of `warn`. Lucía should print `assessment`, `reason`, and `status` after each upload. When `content_scan` is null, the version has not been scanned.

Claude Enterprise organizations alone can use this API; Claude Platform (Claude Console) organizations and organizations with HIPAA readiness enabled cannot.